**Two remedies for a mismatch between agent and environment**

Imagine an agent whose enabled search tool permits `arxiv.org`, paired with a cloud environment whose host list does not include it. If that environment uses `limited` networking, Claude Managed Agents (beta header `managed-agents-2026-04-01`) rejects session creation with status 400, and it would equally reject a session update introducing that entry. One remedy widens the environment: add `arxiv.org` to `allowed_hosts`. The other narrows the tool: delete `arxiv.org` from its `allowed_domains`.